Fresh from a hackathon, an airline-lounge support agent still has the shortest setup call that worked: a name and a type, with nothing about which sites it may contact. The developer assumes that saying nothing means the safest behavior.

With Claude Managed Agents (beta), a cloud environment create request that omits `networking` (C#, Go: `Networking`) might get `unrestricted`. Include the field in every create request, set its type to `limited`, and put only the hosts the agent needs in `allowed_hosts` (Java, PHP: `allowedHosts`; C#, Go: `AllowedHosts`). This agent needs the help center alone. In the Python SDK:

```python
environment = client.beta.environments.create(
    name="support-agent",
    config={
        "type": "cloud",
        "networking": {
            "type": "limited",
            "allowed_hosts": ["help.example.com"],
        },
    },
)
```

On Amazon Bedrock, some of these settings are not available or have other defaults, so check the differences before relying on them there.